**Question:** I wrote a script that posts to Claude Code's cross-session messaging inbox socket. It opens the connection first, does a slow job, then writes the result, and lately the connection is closed by then. What changed?

**Answer:** Claude Code 2.1.243 changed the cross-session messaging inbox socket to close any connection that sends no complete line within 30 seconds. If your slow job takes longer than that, the socket closes the connection before your script writes anything. A partial line doesn't count, since the condition is a complete line.

Reorder the script: finish the job first, then connect and send. Scripts posting to the inbox socket should connect once their data is ready.